**Following the Claude Meetings assistant through a meeting**

Entering a call (`joined`), failing to enter it (`join_failed`), leaving it (`ended`), a request to pause or resume (`paused`, `resumed`), and an instruction on whether an external guest counts as a colleague (`guest_trusted`, `guest_trust_removed`) are all events that Anthropic's Compliance API logs for the Claude Meetings assistant, with `unspecified` as one more possible value. One activity type covers them in `GET /v1/compliance/activities`: `meeting_assistant_updated`, where the value sits in the `action` field.